**Response shape of `GET /v1/compliance/apps/artifacts/{artifact_version_id}`**

`GET /v1/compliance/apps/artifacts/{artifact_version_id}`, the Claude API compliance endpoint for artifact metadata, answers a successful request with status 200 and a JSON object of eight fields: `id`, `artifact_type`, `claude_chat_id`, `created_at`, `md5`, `size_bytes`, `title` and `version_id`. With placeholder values, the object looks like this:

```json
{
  "id": "id",
  "artifact_type": "artifact_type",
  "claude_chat_id": "claude_chat_id",
  "created_at": "2019-12-27T18:11:19.117Z",
  "md5": "md5",
  "size_bytes": 0,
  "title": "title",
  "version_id": "version_id"
}
```